**Q: I prompt a human for tool approvals in my Claude Managed Agents Python client. Since enabling async tools I get overlapping prompts, and I'm unsure what should happen if my prompt code crashes. Any advice?**

Async tools let calls run concurrently, so several can ask at once. Wrap the approval in a `threading.Lock` so the person sees one request at a time. For failures, fail closed: answer `"deny"` when the approval code raises, and also when the client runs unattended.

```python
import threading

approval_lock = threading.Lock()

def confirm(call) -> None:
    try:
        with approval_lock:
            # approve() is yours; return False when unattended
            result = "allow" if approve(call) else "deny"
    except Exception:
        result = "deny"
    reply = {"type": "user.tool_confirmation", "tool_use_id": call.id, "result": result}
    client.beta.sessions.events.send(session.id, events=[reply])
```

This way a crash in `approve()` still gives the waiting call an answer.